What does a customer look at before agreeing to link their Claude organization to a product? They see what the product's OAuth app is asking for, along with the app's logo and name. All three appear on Claude's approval page at `auth.claude.com`, which the product's back end sends the customer's browser to during the Linked billing flow of Claude Platform OAuth, a service still in beta.